An IT business partner at a pharmaceutical sponsor has been asked to write two lines for an internal newsletter explaining what staff can do once Claude is linked to the company's Medidata account. He wants to be accurate and avoid overpromising.

The Medidata connector in Claude supports two key use cases today. The first, Site Ranking, ranks clinical trial sites by predicted enrollment rate to inform site selection, and it is limited to subscribed customers of Medidata's Intelligent Trials/Study Feasibility application. The second, Platform Help, gives Claude access to Medidata's Knowledge Hub documentation so that users can ask how to use Medidata products, and all Medidata platform users can access it. His newsletter can name those two services and add that Medidata will continue to add more functionality to the connector regularly.